**My Python job flips Claude Enterprise members between `user` and `managed`. What's the minimum set of scopes for each direction?**

The answer depends on the role you are setting. Setting `user` takes an Enterprise Admin API key with `write:members` only. Setting `managed` takes both `write:members` and `write:rbac_groups`, because a managed member's permissions come from the custom roles attached to their groups. This Python SDK call therefore needs both scopes:

```python
import anthropic

client = anthropic.Anthropic()

user = client.organization.users.update("user_01AbCdEfGhIjKlMnOpQrSt", role="managed")

print(f"role: {user.role}")
```

A job that handles both directions with one key should hold both scopes. The underlying Admin API endpoint is `POST /v1/organizations/users/{user_id}`.